**How to choose a grouping for artifact and connector activity**

The Claude platform's organization Analytics API accepts the same three grouping dimensions for artifact activity and for connector activity. Two types define them:

```
AnalyticsArtifactGroupBy = "product" or "rbac_group_id" or "user_id"
AnalyticsConnectorGroupBy = "product" or "rbac_group_id" or "user_id"
```

1. **Start from the ungrouped artifact data.** Artifacts are classified by canonical MIME type (8 values, including `other`) crossed with shared versus private. This small finite cube comes back as the full set of non-empty buckets, with no ranking and no pagination.

2. **Add a dimension for a finer artifact cut.** Set `group_by[]` to `product`, `user_id` or `rbac_group_id`:

```
group_by[]=product
```

Each `AnalyticsArtifactActivity` row is then split further by the flat group keys.

3. **Read grouped artifact counts as scoped.** After grouping, a count applies only to the cut that its row represents.

4. **Turn to connector data for connector questions.** `AnalyticsConnectorActivity` is the object with per-connector activity data for a given day. Any of the three `AnalyticsConnectorGroupBy` values is a dimension for grouping that activity.

5. **Match the connector metrics object to the product.** One connector's activity on one day is described by `AnalyticsConnectorChatMetrics` for Claude.ai, by `AnalyticsConnectorClaudeCodeMetrics` for Claude Code, and by `AnalyticsConnectorCoworkMetrics` for Cowork.